Deepak maintains a build tool whose contributors work on Mac, Linux and Windows. He is writing a note on whether sandboxed commands can see servers running on a contributor's own machine, and he needs to know if the answer is the same everywhere.

In Anthropic Sandbox Runtime (srt) it is not. On Windows (alpha), opening loopback with `network.allowLocalBinding` makes services listening on the machine's loopback addresses reachable from sandboxed commands, whoever started them. That matches what happens on macOS when the same setting is on. Linux works differently: it gives the sandbox its own loopback instead.

Deepak's note can group Windows and macOS together for the setting-on case and describe Linux separately. He should add that Windows also needs an install made with `windows-install --allow-loopback`.